During the first 30 to 60 days of a Claude Enterprise deployment, hands-on help with real tasks is particularly valuable to users. An organization can supply it by setting a recurring time, every week or biweekly, when anyone may drop in with actual work and go through it with a champion, meaning one of the early adopters chosen to drive adoption. These sessions are known as Office Hours.